Connecting an agent to MCP servers in Claude Managed Agents (beta) involves two places: the agent holds the server declarations, and the session provides credentials by way of a vault. Developers arriving from the Claude Agent SDK will notice the split, because there configuration and authentication sit together. The SDK setting to take apart during migration is `mcp_servers` in Python, or `mcpServers` in TypeScript.